Forced tool use, which a Messages API request asks for with the tool choice values `any` or `tool`, is unavailable on Claude Sonnet 5.6. Sending either value can produce a 400 error. The model accepts just two tool choice values, `auto` and `none`. Requests that depended on `any` or `tool` with an earlier model need an alternative to forced tool use when they move to Claude Sonnet 5.6.